Daffy MCP, the Claude marketplace plugin for the donor-advised fund Daffy, includes charity search. A user can search 1.5M+ US nonprofits by name or by cause, or look up a single one by its EIN (Employer Identification Number). For a charity found this way, the user gets four details: its mission, location, website and Daffy profile.